To make sure Claude Code users sign in through claude.ai and only within the company's organization, an administrator adds two entries to the managed settings file, `managed-settings.json`. The value `"claudeai"` restricts the method and goes in `forceLoginMethod`. The organization's UUID, written inside an array in this example, restricts the organization and goes in `forceLoginOrgUUID`. Swap the `x` placeholder for the real identifier before deploying:

```json
{
  "forceLoginMethod": "claudeai",
  "forceLoginOrgUUID": ["xxxxxxxx-xxxx-xxxx-xxxx-xxxxxxxxxxxx"]
}
```